A cloud architect at a retailer reaches Claude through Microsoft's cloud, while a sister company uses AWS. Both teams want to stop resending whole conversations on each agent turn, and she needs to check whether the option exists where each of them works.

The option is message threads, the Messages API feature in which an agent sends the conversation once and afterward only what is new. In its November 2, 2026 announcement, Anthropic listed four places where the feature was available in public beta: the native Claude Platform, Claude Platform on AWS, Claude in Microsoft Foundry, and Claude Models on Google Cloud (Anthropic managed). Her team is covered if it uses Claude in Microsoft Foundry, and the sister company is covered if it uses Claude Platform on AWS. Either team uses the feature by adding the `thread` parameter to its Messages API requests.